A platform team at a logistics company is building an in-house coding tool on the Claude Agent SDK. Developers watch it work and steer it, much like Claude Code, but the team lead, Marisol, also needs it to follow their naming conventions, format its summaries a certain way, and understand shipping terminology. She worries that writing her own prompt would lose something important.

The fit is the `claude_code` preset combined with `append`. The preset is the Claude Code CLI's system prompt, with its tool guidance and safety rules, selected with `systemPrompt: { type: "preset", preset: "claude_code" }` in TypeScript or `system_prompt={"type": "preset", "preset": "claude_code"}` in Python. `append` places her own instructions after that prompt. Because nothing from the preset is removed, this is the lowest-risk way to customize. It is intended for product-specific rules such as coding standards, output format or domain context.